**Q: Could someone show a working shape for the Python function that feeds Okta tokens to the Anthropic SDK? Not sure about its arguments or return value.**

It takes no arguments and returns the Okta access token as a `str`. For Claude API Workload Identity Federation (WIF), it posts a `client_credentials` request to the `/v1/token` path under your custom authorization server's issuer URL:

```python
import os
import httpx2


def fetch_okta_token() -> str:
    response = httpx2.post(
        f"{os.environ['OKTA_ISSUER']}/v1/token",
        data={
            "grant_type": "client_credentials",
            "scope": "anthropic.access",
            "client_assertion_type": "urn:ietf:params:oauth:client-assertion-type:jwt-bearer",
            "client_assertion": build_signed_client_assertion(),
        },
    )
    response.raise_for_status()
    return response.json()["access_token"]
```

`build_signed_client_assertion()` stands for your code that builds an RFC 7523 JWT signed with the Okta app's private key. `anthropic.access` is an example scope; use one your app has been granted.